Handing off an entire independent code change takes an agent that plans and edits, which on an engineering team is the lead itself. Claude Managed Agents (beta) lets a lead delegate to its own copy while still using specialists. The lead's `description` can state the option: "Plans and makes code changes and integrates specialist reports. A copy can be spawned to own one independent change." What permits the copy is the last item in this Python list, which sits in the `subagents` block of the lead's `multiagent` config:

```python
"predefined_agents": [reviewer.id, test_writer.id, {"type": "self"}]
```

The first two items are specialist agent IDs; the third is the `self` entry.